The Zoom Video SDK for Android, as drawn in the architecture concept of the partner-built Zoom plugin, emits participant and media events. Those events flow back to the Android UI layer. This completes a loop in the design: the UI layer calls the Session ViewModel / Controller, the controller calls the SDK, and the SDK's events return to the UI. The plugin, which helps Claude plan, build and debug Zoom integrations, is part of Anthropic's knowledge-work-plugins GitHub repository.